Respiro, Kostiantyn Vlasenko's stress management app, used a growth strategy that Claude suggested: reaching out to psychologists and mindfulness practitioners who could recommend the app to their clients. Vlasenko said he would never have thought of the idea himself. He tried it, and practitioners started recommending the app, according to Anthropic's profile of May 1, 2026.